A game studio's programmer pulls player statistics from the BigQuery REST API and finds that scores arrive in quotation marks and login times look like `"1.7234567e9"`. Nothing is broken. The bigquery-api skill of the bigquery plugin (anthropics/claude-tag-plugins) explains the cell encoding: every row value is a string inside `{"v": "..."}`, whatever the column type.

An `INT64` comes back as `"42"`, a `BOOL` as `"true"`, and a `TIMESTAMP` as a float seconds-since-epoch string such as `"1.7234567e9"`. Compound values wrap further:

```
repeated field: {"v": [{"v": ...}]}
struct:         {"v": {"f": [...]}}
```

Since the text alone does not reveal what type a value is, the skill's advice is "Parse with the schema, not by eyeballing." The programmer looks up each column's `type` and `mode` in the schema and converts the strings accordingly.